Choosing among Skills, prompts, Projects, MCP (the Model Context Protocol) and subagents is a question for anyone using Claude Code, the API or Claude.ai. Anthropic says interest in how these components work together followed the introduction of Skills. Its answer, published on March 5, 2026 for Claude apps and the Claude Platform, describes each component, the situations it suits and ways of combining them. The article's title is "Skills explained: How Skills compares to prompts, Projects, MCP, and subagents."